**Should I strip `budget_tokens` from requests to older models too?**

*I'm doing a repo-wide cleanup to remove manual thinking budgets. One service is pinned to Claude Opus 4.5. Include it?*

Leave that service alone for now. Claude 4.5 and earlier models support just one kind of thinking, extended thinking, in which you set the budget with `thinking: {type: "enabled", budget_tokens: N}`. They don't support adaptive thinking (`thinking: {type: "adaptive"}`), the mode where Claude chooses when and how much to think.

The route to adaptive thinking for that service is migrating it to a more recent model; Claude 4.6 and later models and Claude Mythos Preview support it. Keep extended thinking in place until the migration happens, then remove the budget. Removal is required if the target is Claude 4.7 or later, where `budget_tokens` causes a 400 error.